**How do I give one Workspace its own rate limits in the Claude Console, and how do I undo that later?**

Open the Rate limits page at platform.claude.com/usage/limits and pick the Workspace from the Workspace dropdown menu. Click "Edit" beside a model to set its limits. You can set a limit for each model tier and limit type with the "Edit" control next to each option.

To return to the organization rate limit, select the model, leave every field empty in the Edit workspace rate limits modal, and click "Save". Organization-level limits apply to each request whether or not the Workspace has limits of its own.